A pushed authorization request (PAR) is an option in Sign in with Claude, currently in beta, that keeps the authorization values out of the browser. Your back end sends values such as `state`, `nonce` and the code challenge straight to `auth.claude.com`, and a confidential client includes its client assertion, a short-lived JWT from its identity provider. The reply holds a short-lived `request_uri`. From there, the browser carries just two things: your client ID and that `request_uri`.